**Four assumptions to drop when building on Claude Fable 5.1**

**"Claude needs rules against bullets and bold."** Earlier Claude models overused both in chat, and many prompts still fight that habit. Claude Fable 5.1 has the opposite tendency: less bold, and fewer headers, lists and quotation marks. Remove the ban, or replace it with conditions. Lists suit a direct request or multifaceted content. An explicit request for minimal formatting means no bullets, headers, lists or bold. Conversational, personal and emotional exchanges stay in plain prose.

**"Prose without clichés is easy to read."** Stock phrases and unexplained jargon are rare in Claude Fable 5.1's writing, yet it is sometimes denser than Claude Fable 5's, with longer sentences and fewer paragraph breaks. An instruction defining "mannered prose", meaning metaphor and flourish in place of direct statement, helps. A user message is the preferred location, and the system prompt works too.

**"Condensing the oldest turns is harmless."** The Claude API accepts a returned thinking block only if everything before it is unchanged, a test called the prefix check. Summarizing older turns in place fails that test and invalidates the prompt cache from the edit onward. Server-side compaction or context editing can trim for you. If your own code compacts, one approach is to send a single summary message plus the new user turn. Nothing fails because no thinking blocks carry over, and the model thinks afresh.

**"Compact as early as possible to save money."** Reading from the prompt cache on Claude Fable 5.1 costs $0.25 USD per million tokens, 2.5 percent of its input price, so reading 200,000 cached tokens comes to $0.05. Other models have their own cache read prices. Compacting early can give up intelligence for a small saving, which is a reason to experiment with later compaction points.